Aisha, a sales development rep, learns that a prospect looked at her company's pricing page and asks Claude which day it happened so she can time her email.

No date is available. The watchlist skill in the Common Room plugin finds visits to high-intent pages (pricing, docs, security, integrations) by querying Organizations with `groupWebVisitLastSeen` in the reporting window, filtered by `groupWebVisitPagesViewed` for those pages. The result carries no visit date, so Claude reports "visited [pages] in the window".

For newly engaging people, it queries contacts at watchlist accounts with `memberLastActivity` or `memberWebVisitLastSeen` in the window and requests `recentActivities` for dated activity. Contact results also carry no visit date, so a web visit appears as "visited in the window". By default, that window is the last 7 days.